**Autocomplete shows `client.beta.environments.work` next to the usual environment methods. What is that for, and do I need it for Claude Managed Agents?**

That resource is called Environment Work, and it is for self-hosted Managed Agents environments. In the Python and TypeScript SDKs, its client methods include:

```
client.beta.environments.work.poller
client.beta.environments.work.stats
client.beta.environments.work.stop
```

It concerns you when you host the environment yourself. Managing environments as resources is done one level up, through `client.beta.environments.create`, `retrieve`, `update`, `list`, `delete` and `archive`. As with other calls under `client.beta.environments`, the SDK automatically attaches the `managed-agents-2026-04-01` beta header.